A workout-plan generator's test cases live in a spreadsheet, and the newest Claude prompt has been run on only some rows. Its developer, writing a custom adapter to produce `state.json` for Claude Platform's hillclimb eval report, wonders what the least is that each row needs.

In the v2 state schema each row is an `Example`, and three fields are required. `id` is a string, `prompt` is a string, and `results` maps each variant id to an array of `RepResult` entries, one per repeated run. That array may be empty for a given variant, which covers the rows not yet run:

```json
{
  "id": "row-17",
  "prompt": "Plan three 30-minute sessions with no equipment.",
  "results": {
    "baseline": [{ "scores": { "safe": 1 } }],
    "v1": []
  }
}
```

Every other `Example` field is optional.